# Postmortem: the desktop agent that died on its second request

**Summary.** Our Python service drives a container desktop with `claude-opus-5-6` and the `computer_toolset_20260801` toolset on the Claude Messages API. Some runs stopped with an `invalid_request_error` right after the first action.

**Cause.** The handler picked the first `tool_use` block out of the assistant's `content` list and ignored everything else:

```python
block = next(b for b in content if b["type"] == "tool_use")
results = [perform(block)]  # perform() is our own executor
```

That works when a response holds one call. The failing runs had received a batch action, meaning a short planned sequence (here a click, typed text and a screenshot) returned as several `tool_use` blocks in one response. We answered one of three. The API rejects any request in which a block of the batch has no answer, so the follow-up call failed.

**A fix we turned down.** One engineer suggested a thread pool, since a batch has the same response shape as parallel tool use. Batches differ on exactly this point: their blocks must run in order, not at the same time.

**The fix we shipped.**

1. The handler walks through all `tool_use` blocks in the order they arrive.
2. It chooses the action from the pair of `toolset_name` and member `name`, such as `"computer"` and `left_click`, then performs it in our container using the block's `input`.
3. It builds one `tool_result` per block, with `tool_use_id` set to the block's `id` and the block's `toolset_name` echoed.
4. If an action fails, it executes nothing further in that batch but still answers every remaining block with `is_error: true`.
5. It places all of the turn's results together in a single new `user` message and calls the API again.